**Nobody on my team remembers whether our claude.ai MCP tunnel dates from the research preview. What gives it away, and does it change anything?**

Look at its page in **Organization settings > Tunnels**. A research preview tunnel shows a **Beta** badge or a **Beta token**, or it has no **Connect tokens** section. If any of those fits, work through the research-preview upgrade checks before attempting an upgrade.

One combination means you can't proceed yet. A page with no **Connect tokens** section and no banner indicates that your Claude Enterprise organization lacks access to MCP tunnels. Ask your Anthropic account team for access, since research preview access doesn't carry over, and then check the page again to find your path.